Episodes for a small podcast network get trimmed and renamed by scripts, and the producer lets Claude choose the shell commands. For convenience, the prototype runs on her everyday laptop under the administrator account.

That setup needs to change before real use. The Claude API's bash tool (`bash_20250124`) is a client tool: Claude names a command in a `tool_use` block, and the application executes it. Whatever Claude requests gets run with the permissions of the account hosting the shell, so each command has to be handled as untrusted input.

The session should move into an isolated environment, such as a container or a virtual machine. Inside it, the shell should run as the least-privileged user that can still do the job, which here means an account able to edit the audio folder instead of an administrator.